**Briefing: the egress allow list in the Claude Agent SDK TypeScript repository**

*Where the rules are written.* The repository anthropics/claude-agent-sdk-typescript has a CLAUDE.md file that describes itself as "Guidance for Claude Code and other coding agents working in this repository." Its content is security hardening for GitHub Actions, and one of the protections it sets out is a network allow list.

*What the list does.* Workflow jobs that call Claude run on a GitHub-hosted runner with a firewall on outbound traffic. The file `.github/egress-firewall.yaml` records which hosts those jobs may reach. GitHub's firewall may also allow hosts by default, and the listed hosts are permitted in addition to any of those.

*The setting to preserve.* The file contains this line:

```yaml
mode: enforce
```

CLAUDE.md tells agents to keep it, because it is what makes the firewall block the remaining hosts, meaning those neither listed nor allowed by default.

*Adding a host.* The instruction is to follow the header of `.github/egress-firewall.yaml` itself.

*How the list is verified.* The check `.github/workflows/workflow-hardening.yml` fails on four states of the allow list:

- the list is missing;
- the list is empty;
- the list is not set to `mode: enforce`;
- the list names a host with `*`.

An edit that deletes every host, changes the mode or introduces a host containing `*` therefore produces a failing check.